A market researcher asked Claude to pull in a dozen long reports at once and hit the error "Prompt is too long". His usual remedy was to abandon the session and start over. His firm used Claude Desktop in a third-party deployment.

Claude Desktop v6.28899.2 (2026-11-19) improved recovery from that error in Cowork, Chat and Code when one reply's tool results overfilled the context window, the amount of text a model can take in at once. Claude now compacted the conversation without the largest results and went on, or the next message worked. The researcher could send another message before giving up on the session.

Recovery wasn't universal. Scheduled tasks, very large PDFs and some gateways could still end the session.